**Q: What happens if the lead tries to kill a subagent that already finished, or passes a wrong ID?**

The handler skips it. In the Claude Cookbook's async multi-agent orchestration recipe (Anthropic Python SDK with `asyncio`), `kill_subagents` is a custom tool that cancels running helpers the lead agent no longer needs. It takes a required `subagent_ids` array of strings with `minItems` 1. `helpers` maps names to tasks, and `hub.status` tracks agent states:

```python
async def _kill(block):
    killed_ids, to_await = [], []
    for sid in block.input["subagent_ids"]:
        if sid in helpers and not helpers[sid].done():
            helpers[sid].cancel()
            hub.status[sid] = "done"
            to_await.append(helpers.pop(sid))
            killed_ids.append(sid)
    await asyncio.gather(*to_await, return_exceptions=True)
    return f"cancelled: {', '.join(killed_ids)}" if killed_ids else "no matching active helpers"
```

Only a task that exists and is not yet done gets cancelled, marked "done" and awaited. If nothing matched, the lead receives "no matching active helpers".